**Side by side: hand-written loop or session tool runner for Managed Agents custom tools**

Custom tools in Claude Managed Agents (beta, `client.beta` in the TypeScript SDK) are run by the client. A TypeScript application has two ways to do that. It can write the entire streaming loop, or it can start the SDK's session tool runner next to an event loop of its own.

| Job | Whole loop written by hand | With the session tool runner |
|---|---|---|
| Running allowed custom tool calls | Your code | The runner |
| Sending their results | Your code | The runner |
| Reconnecting | Your code | The runner reconnects, and your own loop must still reconnect until the turn is over |
| Sending `user.tool_confirmation` | Your code | Your code |
| Showing the agent's messages | Your code | Your code |

Starting the runner takes a session ID and an options object:

```typescript
const runner = client.beta.sessions.events.toolRunner(session.id, {
  tools: [runTests],
  maxIdleMs: 0,
});
```

Each entry in `tools` is a `betaZodTool` definition whose name matches the tool on the agent, so `runTests` is named `run_tests`. Passing `0` for `maxIdleMs` removes the idle timeout.

Choosing the second column brings two obligations. The first concerns approvals. A basic stream loop checks `event.evaluated_permission === "ask"` only for `agent.tool_use` and `agent.mcp_tool_use`. Since the runner never sends a confirmation, that branch has to cover `agent.custom_tool_use` too. The extended branch answers `allow` or `deny` and stops there, because executing the tool remains the runner's task.

The second concerns the package version. An older runner can execute a custom tool call that was denied, so an application that depends on the runner should be on the latest `@anthropic-ai/sdk`.